The README of Anthropic's `browser-use-demo` quickstart, in `claude-quickstarts`, records a limitation: the demo's current Playwright implementation hits CAPTCHAs when it searches Google.com. To avoid them, the README recommends specifying the website in the prompt given to Claude. Its example has the form "navigate to Anthropic.com and search for x".